**Q: I want to show how our revenue mix by product shifts month to month. My guess is that Anthropic's data-visualization skill would suggest a stacked area chart. Correct?**

**A:** Yes. For composition over time, the data-visualization skill in the Data Analyst plugin (anthropics/knowledge-work-plugins) names the stacked area chart as the best choice. Its alternative is a 100% stacked bar, for when the focus is on proportion.

The skill lists part-to-whole composition as a separate case, and there its first recommendation is a stacked bar chart. It gives two alternatives for that case: a treemap when the data is hierarchical, and a waffle chart.